Henrik, a finance analyst, gets useful results from an automated assistant, but he wants them in a form his colleagues can work with. His director wants a view that stays current, his teammate wants something to interact with, and Henrik wants a report whose successive versions are kept.

Gumloop, an AI agent platform on the Claude Marketplace, lists a feature named Artifacts that applies here. The listing describes it this way: "Turn agent output into versioned files, live dashboards, and interactive tools." Each of the three forms lines up with one request. A versioned file suits Henrik's report, a live dashboard suits the director, and an interactive tool suits the teammate. In all three cases the starting material is what the agent produces, and Artifacts is the Gumloop feature that converts that output into the chosen form.